# Timeline of a Remote Camera Control Session in the Zoom Meeting SDK

This sequence, based on the Zoom plugin's Windows Meeting SDK guide `video-advanced.md`, follows two apps. The *requester* wants to move another participant's PTZ (Pan-Tilt-Zoom) camera through `IMeetingCameraHelper`. The *owner* is the participant whose camera it is. Both callbacks below are members of the event interface `IMeetingVideoCtrlEvent`.

1. **The requester checks.** It calls `CanControlCamera()` on the helper. A false result means control has to be requested first.
2. **The requester asks.** It calls `RequestControlRemoteCamera()`. If the return value is not `SDKERR_SUCCESS`, the request has failed, perhaps because the owner lacks a PTZ camera. Movement waits until a callback confirms permission.
3. **The owner is notified.** Its `onCameraControlRequestReceived(unsigned int userId, CameraControlRequestType requestType, ICameraControlRequestHandler* pHandler)` callback receives the type `CameraControlRequestType_RequestControl`.
4. **The owner answers.** It calls either `pHandler->Approve()` or `pHandler->Decline()`.
5. **The requester learns the outcome.** Its `onCameraControlRequestResult(unsigned int userId, CameraControlRequestResult result)` callback delivers `CameraControlRequestResult_Approve`, meaning that the camera can now be controlled, or `CameraControlRequestResult_Decline`, meaning that the request was declined.
6. **The requester finishes.** Once it no longer needs the camera, it calls `GiveUpControlRemoteCamera()` on the `IMeetingCameraHelper`.
7. **The owner hears of a release.** A request type of `CameraControlRequestType_GiveUpControl` in `onCameraControlRequestReceived` tells it that the user has released control of the local camera.

One further result can reach the requester. `CameraControlRequestResult_Revoke`, delivered through `onCameraControlRequestResult`, reports that its control of the camera was revoked.